`code.claude.com` and `claude.com` are reached on port 443 during sessions in a Claude Code self-hosted environment, which runs cloud sessions on runners you deploy inside your network. They serve documentation lookups by the built-in claude-code-guide agent and pre-approved WebFetch requests. If egress rules block the two hosts, only documentation lookups are affected. Self-hosted environments are a public beta offered on Team and Enterprise plans.